Code that builds a JWT and signs it inside your application is not part of a Claude Platform OAuth (beta) integration. Your back end obtains the JWT from your identity provider, which is its issuer and signer, and passes it along. Validation at `auth.claude.com` relies on the keys registered for that provider and on what your app's settings specify. This JWT is called the client assertion, and the scheme is a variation of `private_key_jwt` (RFC 7523).